**`status: "running"` on a `tool_result` block**

`status: "running"` marks a `tool_result` block in the Claude Messages API as a running result for an async tool call. The API accepts it only when the call's tool is a custom tool that the request defines. The same condition applies to a `tool_result` that follows an earlier result of the same call. Otherwise the request fails with a 400 error containing this text:

```text
a `tool_result` can set `status: "running"`, or follow an earlier result of the same call, only when the call's tool is a custom tool that the request defines.
```